Test case generation is a capability of Anthropic's Developer Console that arrived on July 9, 2024. It produces test cases for a developer's prompts automatically, and it uses Claude to generate them. A developer working on a prompt for the Claude API can get test cases this way without writing each one by hand.